Wiping everything and starting over is the first instinct of a platform engineer at a seed supplier when Argo CD reports a failed sync at the setup stage of the company's Claude Enterprise MCP tunnel. The order matters, because cleanup deletes the setup Job and its log goes with it.

The engineer reads the error first:

```bash
kubectl -n mcp-tunnel logs job/mcp-tunnel-setup
```

The error gets corrected with its fix from the setup errors list, including another setup run if the fix calls for one. Only then does the engineer delete the setup Job and the other objects that the sync left behind:

```bash
kubectl delete job,sa,role,rolebinding,netpol -n mcp-tunnel \
  --field-selector metadata.name=mcp-tunnel-setup
```

A new sync follows. An install under another name uses that name wherever `mcp-tunnel` appears.